**Q: Claude skips the reasoning block our prompt asks for. Is it fair to write off the whole scaffold section of this Claude API prompt as ignored?**

No. One ignored instruction tells you about that instruction only, and mixed results are what to expect. In a measured case, a forced-reasoning ritual (an instruction requiring a reasoning block) counted zero everywhere, while a plan-file instruction was engaged in 17 of 20 runs.

Count each instruction separately in your existing transcripts. For each one, tally the artifact it demands, such as plan-file writes or repeated reads, then subtract the times the marker appears in the prompt text itself. A near-zero corrected count marks ignored text, which is nearly free while cached. A high count marks a live instruction that is driving actions and therefore cost.